**Starting the finished Ruby MCP weather server**

To have the completed Ruby weather server from the Model Context Protocol (MCP) tutorial waiting for messages from an MCP host, such as Claude for Desktop, it must be launched. Claude for Desktop uses the same command line when the server is registered in its configuration, running it inside the project directory. The command is `bundle exec ruby weather.rb`:

```bash
bundle exec ruby weather.rb
```